A design agency's review tool, written in Go, uploads client briefs to Claude with a one-day lifetime. Reviews often slip by a week, so the developer sketches an "extend" button that would push back the cutoff on a brief that is already stored.

The Claude Files API does not allow that edit. A file's expiry is set at upload through `ExpiresInSeconds` in `anthropic.FileUploadParams`, and it can't be changed later. With the Anthropic Go SDK (`client.Files`, no beta header, SDK 1.65.0 or later), the decision therefore belongs in the `client.Files.Upload` call.

The agency should choose a value that covers late reviews from the start, within the range of 3,600 to 7,776,000 seconds counted from the upload. Two weeks would be `ExpiresInSeconds: anthropic.Int(1209600)`. The choice matters because a message that references an expired file fails.